**`marketplace_id` when creating a plugin**

`marketplace_id` tells the Claude Enterprise Plugins API which marketplace a new plugin is uploaded into. A release pipeline finds the ID with the first request below and passes it to the second:

```
GET /v1/organizations/plugin_marketplaces?owner_type=organization&source=manual
POST /v1/organizations/plugins
```

Omitting `marketplace_id` selects the library marketplace. The first build becomes the served version, the one members receive, and `latest_version_id` in the response gives its ID.